**Design note: Access Transparency and retained data under Enterprise Frontier Safeguards**

This note records the lasting effects that a team should plan around before adopting Enterprise Frontier Safeguards (EFS, in beta) on Claude Platform on AWS.

*Access Transparency.* This feature keeps a record of Anthropic personnel accessing the data that it covers. After it is on, it stays on. On Claude Platform on AWS it activates workspace by workspace, and either of two actions triggers it: turning on EFS for the workspace, or attaching a customer-managed key to the workspace. Teams that also use Claude Platform or Claude Models on Google Cloud (Anthropic managed) should expect a third trigger on those platforms, where turning off Anthropic Human Review for a workspace activates it too. A company that offers EFS to its own customers follows different Access Transparency rules, and those rules are confined to the organization carrying the customers' traffic. For an inventory of which organizations and workspaces currently have Access Transparency, ask the Anthropic account team.

*Copies of API traffic.* Once the organization has EFS access, any workspace configured to retain data may hold copies of API requests and responses. This is true whether the workspace retains data in Anthropic-managed storage or in your own bucket. Your team can read such a copy in only two situations: you have connected **Safety Case and Transcript storage**, or Anthropic has flagged the copy for your review.

*Design implication.* Changing workspace or organization settings afterward leaves copies that were already kept in place. Review which workspaces retain data before the terms are accepted, since a later settings change won't clear them.